Who reads the text of a Claude Code slash command? Claude does, so the body should direct Claude's actions rather than announce to the user what is about to happen. A security command, for example, opens with "Perform comprehensive security review checking for:" and closes with "Prioritize issues by severity.", both orders given to the agent. This guidance, that commands are instructions for Claude and not messages to users, is stressed at the top of the simple command examples in the plugin-dev plugin's command-development skill, in anthropics/claude-plugins-official.